**REVIEW.md (anthropic-sdk-csharp): missing checks that go unreported**

The "Don't report these" list in `REVIEW.md` of anthropics/anthropic-sdk-csharp, the Anthropic SDK for C#, covers a missing runtime check of an API response, a missing runtime type check of input the caller's types cover, and missing client-side validation. Reviewers must not suggest one as an idiom or for robustness. The exceptions are a value that decides a security or permission question, and reading into an error body that may not be an object, where the read would otherwise throw. What an application can do to its own process, credentials or telemetry is also excluded.